**Short reference versus `id` on an async tool call**

The short reference is part of the text that the Claude API adds to results of async tools, and each async call receives one. It is separate from the call's `id`, such as `toolu_01`. Claude is its only user, so the application neither sends it nor parses it. The reference may surface in Claude's responses or thinking, where anyone with access, including end users, can read it. It is no proof that a result is real.